A link that was active this morning can be gone by the afternoon without any action on your side. Customers of an app on Linked billing control their own end of the link, and they can cut it at any moment from the Linked platforms page (platform.claude.com/keys/linked-platforms). Expect no message from Anthropic when they do. Keep in mind, too, that the feature is part of Claude Platform OAuth, prerelease software that might not suit production and whose behavior, parameters and endpoints can still change.